**Store ID always goes first, right?**

*I've been passing `store.id` as the first argument to every memory method in the Python SDK. `list` is fine, so I assumed `retrieve` and `update` work the same way.*

They don't. In Claude Managed Agents memory stores (public beta), `list` and `create` take the memory store ID as the first positional argument. `retrieve` and `update` take the memory ID first, and the store ID goes in the `memory_store_id` keyword.

```python
memories = client.beta.memory_stores.memories

memories.list(store.id, path_prefix="/")
mem = memories.create(store.id, path="/faq.md", content="Office opens at 9.")

memories.retrieve(mem.id, memory_store_id=store.id)
memories.update(mem.id, memory_store_id=store.id, content="Office opens at 8.")
```

The ID prefixes help you check your arguments, since store IDs start with `memstore_` and memory IDs start with `mem_`.